**Asking Claude to change a design system**

Asking Claude to change a design system is possible in Claude Desktop on third-party (3P) from version 20.10192.0. It works in a chat, a task, or a Code session that runs on the computer, and it applies to a design system (a folder of brand files for designs and slides) that the user added on that computer. Claude edits the copy that Claude Desktop keeps and leaves the original folder as it was. As a result, clicking **Update** later and choosing that folder again replaces Claude's changes with the folder's files.